Adding an AI pilot to the duties of people who are already stretched is the staffing pattern Anthropic advises companies to avoid. After the pilot has been chosen, its team should instead be set up with clearly defined roles and time dedicated to the work. That staffing advice is part of Anthropic's Enterprise AI Transformation Guide.